`customHeadersHelper` (Claude Code v2.1.341 or later) names a command that prints HTTP headers, and Claude Code caches its output. The command runs again for a request in three cases. The headers are older than five minutes, or older than the interval in the `CLAUDE_CODE_CUSTOM_HEADERS_HELPER_TTL_MS` environment variable. A JSON Web Token (JWT) in the headers expires within 30 seconds and had more than 30 seconds left when the command printed it. The request fails with `401` or `403`, in which case Claude Code resends it once if the new headers differ.